**Do calls to Claude Managed Agents endpoints eat into my Messages API requests per minute? I'm creating lots of sessions and polling them.**

They don't. Claude Managed Agents endpoints have their own rate limits, applied per organization and kept apart from the Messages API limits. The allowance depends on the kind of operation:

- Create endpoints, such as those for agents, sessions, and environments: 300 requests per minute.
- Read endpoints, such as retrieve, list, and stream: 1,200 requests per minute.

In your case, creating a session falls under the 300 per minute limit, and retrieving it afterward falls under the 1,200 per minute limit. Because these apply to the organization, budget for the combined traffic from all of its applications.